# Where the reg-gap-analysis skill gets its work

The reg-gap-analysis skill belongs to the ai-governance-legal plugin in Anthropic's claude-for-legal repository. It compares a new AI regulation or piece of guidance with a legal team's current AI governance posture and produces a gap list with a remediation plan. Work reaches it from two neighboring workflows in the same plugin, and a separate plugin can start it automatically.

The first input is the aia-generation skill. An AI impact assessment, or AIA, flags the regulatory obligations that attach to a specific system. Those flagged obligations feed into the gap analysis under two conditions: when the regulation is new, or when coverage is uncertain.

The second input is use case triage. When a newly triaged use case hits a regulatory trigger, the gap analysis runs on the specific requirement for that type of use case. The two inputs therefore differ in their starting point. An AIA starts from a particular system and the obligations flagged for it, while triage starts from a use case type and the requirement it triggers.

The skill does not track regulatory changes proactively. It describes itself as "the manual version" and runs when a user points it at a change, for example:

```
/ai-governance-legal:reg-gap-analysis "EU AI Act high-risk provisions"
```

Proactive monitoring is the job of the regulatory-legal plugin, if that plugin is installed. It watches feeds and triggers the gap analysis automatically when something relevant changes.